A user who connects an MCP client identified by a metadata URL may receive `error=invalid_client` or `invalid_request` from the authorization server where a consent page would otherwise appear. In the Model Context Protocol (MCP) specification, version 2026-07-28, those two error values are what the authorization server sends to the user when validation fails in the Client ID Metadata Documents flow, for instance because the document's `client_id` does not match its URL.